`oauth_scope` is the federation rule setting behind a 403 that follows a working Workload Identity Federation exchange. The matched rule grants the minted Anthropic token an OAuth scope, reported in the `scope` field of the `POST /v1/oauth/token` response. A successful exchange is no promise of access to every Claude API endpoint, and a request returns 403 when that scope does not grant access to the endpoint being called.